To tell the Claude API which RBAC Group's Claude Code managed settings to return, a caller puts the group's ID at the end of the URL path. An ID such as `rbac_group_012rppKaSVsmTo6NqRDXQXNF` shows the expected `rbac_group_` prefix:

```
GET /v1/organizations/claude_code/managed_settings/rbac_groups/rbac_group_012rppKaSVsmTo6NqRDXQXNF
```

That string fills the single path parameter, `rbac_group_id`, of Get RBAC Group Claude Code Managed Settings, an endpoint of the beta Claude Code Managed Settings API that only Claude Enterprise organizations can call.